Leila runs a catering business and plans menus in Claude Docs on a Mac laptop. One part of her doc is still labeled "Spring," though it now holds the summer menu, and a sore wrist has her avoiding the trackpad.

The parts are doc tabs, and in her layout their list is shown beside the text. She reaches it by pressing Tab from the doc's toolbar and moves to the right row with the Down arrow or Up arrow. Pressing F2 there renames the doc tab. This works only in a doc she can edit, so it wouldn't apply to one shared with her for viewing or commenting.

The same list also gives access to each doc tab's menu. Shift+F10 opens it, and on a Mac laptop like Leila's the combination is Fn+Shift+F10.